**My parser only recognizes "Generated file not found". Are there other wordings?**

*I wrote it after seeing one failure from the Compliance API, and now unmatched 404s keep slipping through.*

There are several, all with type `not_found_error`. The metadata endpoint for tool-generated files returns `Generated file not found`. The content endpoint returns `Generated file content not found` or `File content not found`. Either endpoint can also answer `File not found` or `Chat conversation not found`.

Which one you get depends on the endpoint, the form of the ID and what is missing. The fix does not change: look up the chat that the file came from with Get chat messages. Match on the HTTP status and `error.type` instead of the text, because messages might be reworded over time.